**Q: I'm new to the Claude Agent SDK. Which folder does my agent run in, and can I move it to a different folder halfway through?**

The `cwd` option chooses the directory where the session runs. It has the same name in TypeScript and Python. Leave it out and the session uses your process's working directory.

```python
from claude_agent_sdk import ClaudeAgentOptions

options = ClaudeAgentOptions(
    cwd="/path/to/repo",
)
```

To run in a different directory, start another session and give it that directory as its `cwd`. If your real goal is only to let tools reach files elsewhere, add those paths with `additionalDirectories` (TypeScript) or `add_dirs` (Python).